An in-house counsel at a medical device maker spends long afternoons switching between a chat with a language model and separate patent databases. He asks a colleague whether the model could reach a patent search engine directly.

Clerq MCP, a plugin in the Claude marketplace, is built for that connection. Once connected, it gives large language models (LLMs) access to Clerq's proprietary semantic patent search engine and its retrieval capabilities. The search engine belongs to Clerq, and the MCP connection is how the model gets to use it.

The listing makes a strong promise about the result: connecting "will dramatically improve patent research workflows." That is the Clerq MCP listing's own claim, and it attributes the improvement to this access to Clerq's search engine and retrieval.